The payload of `external_key.recovered` and `external_key.failed` in Claude API organization webhooks (beta) puts the ID of the customer-managed encryption key, prefixed `ekey_`, in `data.id`:

```json
{
  "type": "event",
  "id": "whe_8c1d5e2a9f4b7036d1e8a5c2f9b40d73",
  "created_at": "2026-11-20T09:14:07.482913Z",
  "data": {
    "type": "external_key.failed",
    "id": "ekey_011CZkZFr7KpXc4nMgSvQh3w",
    "organization_id": "org_011CZkZBj9RsYd3wNcHvKq6t"
  }
}
```

No workspace appears, since one key can serve several. The timestamp `created_at`, which can have fractional seconds, marks Anthropic's first attempt to send the event rather than the moment the key failed or recovered.